Some answers are buried deep in a specification, an article or a documentation page, and the short snippet returned by a search shows only part of what matters. Citing a particular passage from such long-form content requires the whole page. In the Claude API, the way to get it is to add the web fetch tool next to the web search tool, so that search locates the page and fetch pulls in all of it.